Diego runs incident tooling in several regions and wants requests about the US West fleet to reach the US West cluster. With the MCP Events extension (SEP-3415, created 2026-10-05, status Final), he adds the `x-mcp-header` annotation, which turns a subscription argument into an HTTP header, to the event type's descriptor:

```jsonc
"inputSchema": {
  "type": "object",
  "properties": {
    "region": { "type": "string", "x-mcp-header": "Region" },
    "severity": { "type": "string" }
  }
}
```

A client on the Streamable HTTP transport that polls `incident.created` with the region `us-west1` then sends:

```http
POST /mcp HTTP/1.1
Mcp-Method: events/poll
Mcp-Name: incident.created
Mcp-Param-Region: us-west1
```

The annotation value `Region` completes the header name `Mcp-Param-Region`, and the argument supplies its value. `severity` has no annotation, so it gets no header. Diego's router reads the method, the event name and the region without opening the body.